**Q: New to this. When I call the Claude API's usage analytics endpoint, do I get one row per request, or what does a row stand for?**

Rows are aggregates, not individual requests. The beta endpoint `GET /v1/organizations/analytics/usage` returns a `data` array of `BetaAnalyticsUsageItem` rows, sorted as `order_by` and `order` specify. You get one row for each combination of your `group_by[]` dimensions that has usage in the range, and also one per time bucket if you set `time_bucket_width`. Set neither and a single row covers the whole range.

Each row's `group` object holds the dimension values. A dimension field is filled only when you grouped by that dimension.

```
GET /v1/organizations/analytics/usage?starting_at=2026-03-01T00:00:00Z&group_by[]=model&group_by[]=product
```

This request yields one row per model and product pair with usage. `group.model` and `group.product` carry the values, while `group.context_window` stays null.